**Q: Dusting off a side project with a model dropdown that offers Claude 2.0, Claude 2.1, Haiku 3 and Haiku 3.5. Which entries can stay?**

None of the four, if you call the Claude API. Claude 2.0 (`claude-2.0`) and Claude 2.1 (`claude-2.1`) were both retired on Jul 21, 2025. Claude Haiku 3.5 (`claude-3-5-haiku-20241022`) followed on Feb 19, 2026, and Claude Haiku 3 (`claude-3-haiku-20240307`) outlasted it by about two months, until Apr 20, 2026.

Those dates also apply to Claude Platform on AWS, Microsoft Foundry and Claude Models on Google Cloud (Anthropic managed), while Amazon Bedrock and Google-managed Google Cloud set their own schedules. The Haiku models still served are Claude Haiku 5.5, the current one, and the previous-generation Claude Haiku 4.5.